**Q: Money aside for a moment, which setup got the best score on Anthropic's 370-task coding benchmark? I'd have guessed Claude Opus 5.5 turned all the way up.**

Close, but the top score belongs to Claude Fable 5.2 running alone at `high` effort, its default on the Messages API. It reached 93.5% at $5.39 USD per attempt on Anthropic's internal agentic-coding benchmark, where each repository's own tests grade the work.

Claude Opus 5.5 alone at `xhigh`, the highest effort level it was run at there, solved 91.1% for $4.11 USD per attempt. That leaves Claude Fable 5.2 ahead by 2.4 points for $1.28 more per attempt.

Both figures come from one attempt per task, so they rest on fewer samples than the configurations that ran five attempts per task.